In January a student inherits an eviction case from someone who graduated in December. She needs last term's notes, the record of calls with the client and the upcoming due dates, and she doesn't know where to look.

Her clinic uses the legal-clinic plugin from Anthropic's claude-for-legal repository, which keeps each of these records in a fixed place:

```
deadlines.yaml
handoffs/[YYYY-term]/_summary.md
handoffs/[YYYY-term]/[case-id].md
client-comms/[case-id]/log.md
```

The file `deadlines.yaml` is the operational deadline ledger. Under `handoffs/`, each semester has a folder of handoff memos, made up of a `_summary.md` and one file per case. Under `client-comms/`, each case has its own folder with a `log.md`, the communication log for that case. She opens last term's memo for her case ID, then that case's log, then the ledger.